Tomás keeps a personal automation in `~/.claude/settings.json` that runs at the start of each Claude Code session. He opens a freshly cloned folder in his terminal, a prompt asks whether he trusts it, and his automation hasn't run, although he wrote it himself.

His automation is a hook, a command that Claude Code runs automatically on an event such as `SessionStart`. Claude Code checks workspace trust before it runs any hook from a settings file. In an interactive session it holds back hooks from every settings file, and his own user-level file is no exception.

To release them, Tomás accepts the workspace trust dialog for the folder. Accepting it for a parent directory whose trust extends to the folder works too. This rule covers interactive sessions only: non-interactive sessions, such as `-p` runs, skip the dialog and treat the folder as trusted.